**Will /claude-api migrate rewrite my whole monorepo if I forget to give a path?**

*I'm nervous that naming just the target model means it starts editing everything in sight.*

It won't start that way. `/claude-api migrate`, the subcommand of the `claude-api` skill in Claude Code that moves code to a newer Claude model, asks first whenever the scope is unclear. Naming only the target model is such a case. Before any edit, you choose among the entire working directory, a subdirectory, or a list of files. You get this same question whether the code uses the Messages API or Claude Managed Agents (beta). You can also state the scope up front, for example `everything under src/`.